Picture an agent with a `database_query` tool and a `calculator` tool. After the database returns a row, Claude can think about that result, then decide whether to call the calculator or answer, and it can think again once the calculator replies. Reasoning placed between tool calls in this way is available on the Claude API, and on a model using adaptive thinking, such as Claude Sonnet 5.6, it needs no extra setup. Requests using manual extended thinking need a beta header on supported models. The feature is named interleaved thinking.